Porting a PostgreSQL extension to MySQL with a dedicated porting guide is, by the account of its Claude marketplace listing, a common use of the extension-building skill in the VillageSQL Skills plugin. Extensions for VillageSQL, which is MySQL with extensions, can be written in Rust or in C++, and C++ is the default choice. The skill offering these options is `vsql-extension-builder`.